A fitness-equipment maker runs an internal Claude assistant with added safeguards. Months later, a product manager wants to handle health data in the same organization and asks the admin to find the setting that withdraws their earlier statement about not handling it.

That statement is the no-PHI record, which Anthropic keeps after an organization confirms in the Verification Portal that it doesn't process protected health information (PHI). The admin can't delete it; only Anthropic support can. Asking for removal carries real risk on Claude Platform. It can end the organization's access to Enterprise Frontier Safeguards (EFS, in beta), and it can cause the organization's API requests to fail, which would hit the assistant already in use. Workloads with PHI belong in an organization that doesn't get EFS.